**Q: Can Claude actually set up a new DocSend Space and change it afterward, or is the connector read-only?**

It is not read-only. The DocSend connector for Claude includes tools for both creating and updating Spaces, the Dropbox DocSend containers for shared content, along with their parts. Four tools create things: `create_space`, `create_space_folder`, `create_space_group` and `create_space_link`. Three tools update them: `update_space`, `update_space_group` and `update_space_link`. The pattern is that Spaces, groups and links each have a matching create and update tool, while folders have a create tool, `create_space_folder`. You ask for these changes in natural language, and the connector respects your existing DocSend access controls while Claude makes them.